# Code review: parsing a generated test case in Python

This review covers the parsing code in the Claude Cookbook recipe "Generate synthetic test data for your prompt template" (published August 16, 2024), which calls `claude-sonnet-5-5` through the Python `anthropic` SDK. The recipe asks Claude for a plan in `<planning>` tags and then a `<variables>` block with one tagged value per template variable.

**Reading the reply.**

```python
message = next(block.text for block in response.content if block.type == "text")
```

Keep this form. A Claude API response can begin with a thinking block, so `response.content[0]` is not guaranteed to be the text block.

**Saving the plan and the values.** Here `result` is the reply text and `variables` holds the template's variable names:

```python
planning_match = re.search(r"<planning>(.*?)</planning>", result, re.DOTALL)
if planning_match and not planning_text:
    planning_text = "<planning>\n" + planning_match.group(1).strip() + "\n</planning>"

extracted_variables = {}
for var in variables:
    var_match = re.search(f"<{var}>(.*?)</{var}>", result[result.index("<variables>") :], re.DOTALL)
    if var_match:
        extracted_variables[var] = var_match.group(1).strip()
USER_EXAMPLES.append(extracted_variables)
```

Three details deserve attention:

- The guard `not planning_text` stores a plan only when none is saved yet. A plan that already exists, including one edited by hand, survives later runs. The captured text is wrapped in `<planning>` tags again before it is stored.
- The slice `result[result.index("<variables>") :]` limits each search to the text from the `<variables>` tag onward, so anything earlier in the reply is ignored. Each matched value has its surrounding whitespace stripped.
- The last line has a side effect. `USER_EXAMPLES` is the list that later calls hand to `get_test_data`, the recipe's generation helper, so every parsed case becomes an example for the next request.